A prospective client weighing an advisor's price is shown more than the advisory fee schedule, which may be tiered. The proposal adds the expenses of the underlying funds, an estimate of the total all-in cost, a comparison with industry averages, and a value proposition describing what the fee buys. Anthropic's investment-proposal skill, in the GitHub repository anthropics/financial-services, groups these points on a single page titled "Fee Structure".